A computer use call, in Claude's `computer_toolset_20260801` toolset, is a `tool_use` content block with an `id`, a `name`, a `toolset_name` and an `input`. `name` holds the member tool, meaning the specific desktop action, while `toolset_name` is `"computer"`. Applications route the call by reading both of those fields together.

```json
{
  "type": "tool_use",
  "id": "toolu_01WkoTUvSHDzTBu2xnGk8Ep8",
  "name": "left_click",
  "toolset_name": "computer",
  "input": { "coordinate": [512, 742] }
}
```